**Letting non-Playwright tools find Chromium in cloud sessions**

Cloud sessions in Claude Code include a built-in Chromium, and tools besides Playwright need some way of finding it. According to the changelog for version 2.1.318, cloud sessions gained the usual Chrome names for this reason, so those tools can reach the browser through `CHROME_PATH` and `google-chrome`.